Eli spends evenings in the Model Context Protocol (MCP) Discord, calming heated threads and flagging rude posts for someone else to deal with. He has no wish to own an SDK or merge code, but he would like to handle these situations himself.

The MCP Contributor Ladder has a role for this: Community Moderator. A Community Moderator handles Code of Conduct enforcement and incident handling, and receives moderation tools on Discord and GitHub Discussions.

It is a parallel track, so Eli doesn't have to become a Maintainer first. It does require Member status, the role for established contributors with a minimum of 2-3 months of active participation. Community work and moderation count equally with code toward every role, so his efforts in Discord are a recognized kind of contribution.